**New here! Claude Code showed a dialog about fullscreen at startup, I said yes, it relaunched and crashed. Now there's no error message and no dialog. Is that a bug?**

That's the intended behavior. When you accept the startup dialog for fullscreen rendering (a research preview) and the relaunched session crashes, Claude Code prints neither of its usual failed-start lines. Those lines are `Claude Code's fullscreen renderer didn't finish starting last time on this machine` and `Claude Code's fullscreen renderer has repeatedly failed to start on this machine`. It also won't present the dialog again on that Claude Code version.

You don't need the dialog to try again, because `/tui fullscreen` switches to fullscreen rendering. Running `/tui` alone prints which renderer is active.